The **Create key** wizard in the AWS KMS console, found under **Customer managed keys**, builds the key for customer-managed encryption keys (CMEK) on Claude Platform on AWS. At its Configure key step, confirm four selections:

* **Key type:** Symmetric
* **Key usage:** Encrypt and decrypt
* **Advanced options > Key material origin:** KMS
* **Advanced options > Regionality:** Single-Region key

The next step, Add labels, asks for an **Alias**, for example `anthropic-cmek`.